**Sample upgrade report: a small service moved from `anthropic` Python SDK 0.x to 1.x**

*Model change, needs attention.* The summarizer called the removed `client.completions.create()` with `model="claude-2.1"`. It now calls `client.messages.create()`. The port by itself could not have restored it, because retired models (`claude-2.x`, `claude-instant-*`) return a 404 whichever SDK version sends the request. A model that was still served would have been kept. This one was not, so the pin is now `claude-opus-5-6`. The prompt dates from Text Completions and has not yet been validated against the new model.

*Sampling setting removed.* The same call set `temperature`. A retired pin gets its replacement first, and the replacement decides whether the setting can stay. Opus 4.7 and later return a 400 for a request carrying `temperature`, `top_p` or `top_k`, so the setting was deleted.

*Sampling setting kept.* The classifier has a documented determinism requirement, pins Claude Sonnet 4.6 (which accepts the parameter) and sends API version `2023-06-01`. All three conditions for keeping a setting hold, so the value moved into `extra_body`, which the SDK merges into the request JSON as written:

```python
client.messages.create(..., model="claude-sonnet-4-6", extra_body={"temperature": 0.2})
```

This is the only call that kept a setting. Two other calls passed `top_p` with nothing depending on it, such as a stated requirement or an A/B test, and lost the argument.

*Tests.* One test existed only to confirm that `top_p` was handed through to the client. It was retained and now checks `stop_sequences` and `max_tokens`. `metadata` and `service_tier` are also still valid Messages parameters in 1.x and would have served the same purpose.